A developer on a customer-survey analytics tool notices that Claude requests vanished from OpenTelemetry traces after moving to the `anthropic` Python SDK 1.x. His first idea is to hunt for a replacement instrumentation package with `httpx2` in its name.

Swapping packages is not the fix. The existing `HTTPXClientInstrumentor` works by patching `httpx`, while SDK 1.x sends requests through the fork `httpx2`. Calling `httpx2.alias_httpx()` makes `import httpx` resolve to `httpx2`, provided it runs before the instrumentation library or `httpx` is imported. For instrumentation, the place is the top of the application entry point:

```python
import httpx2

httpx2.alias_httpx()

# instrumentation imports and setup come after this
```

The same call fixes mocking libraries that patch `httpx`. Any `*-httpx2` instrumentation package name he comes across needs verifying as a real, populated release before the project depends on it.